**Which `code-reviewer` wins?**

Anika administers developer tools at a logistics firm. An engineer reports that his personal `code-reviewer` helper in Claude Code seems to follow someone else's instructions. She finds the same name defined in several places.

These helpers are subagents, and when several share a name, Claude Code uses the one from the higher-priority location:

| Priority | Location | Scope |
| :- | :- | :- |
| 1 (highest) | Managed settings | Organization-wide |
| 2 | `--agents` CLI flag | Current session |
| 3 | `.claude/agents/` | Current project |
| 4 | `~/.claude/agents/` | All your projects |
| 5 (lowest) | Plugin's `agents/` directory | Where the plugin is enabled |

The engineer's file sits in `~/.claude/agents/`, at priority 4. It beats a plugin's version, but it loses to the project's copy, to a definition passed with `--agents`, and to one deployed through managed settings.